**Custom data retention on Claude Enterprise plans**

Organizations on a Claude Enterprise plan can decide how long Claude keeps their conversation and project data. The feature is called custom data retention controls, and it is available to Enterprise plan customers. A retention period is the length of time that data stays stored before Claude deletes it.

The starting state has no time limit. An Enterprise organization's chats and projects are retained indefinitely by default, and this changes only when a custom retention period is set.

Once a period exists, it is counted from the last observed activity. What counts as activity depends on the kind of data.

For a chat, the retention period begins at the time of the last message in the conversation. A conversation that was opened long ago but received a message today is measured from today's message.

For a project, the retention period begins at the time the project was last updated. Creating a chat in the project counts as an update, and so does modifying the project's knowledge base. A project whose knowledge base was changed this morning is therefore measured from this morning, however long ago the project was set up.

Chats and projects can each have a custom period, and one rule ranks them: the custom retention periods set for projects supersede the custom retention periods for any chats. An organization that configures both should read the project period as the one that takes precedence.